Disabling the `WebFetch` tool in Claude Desktop also removed its domain check from Code sessions, starting with v6.6395.0 on 2026-11-17. Once `WebFetch` appeared in `disabledBuiltinTools`, the check was skipped, and Setup's Firewall allowlist stopped showing `api.anthropic.com` as a host required for it. This held for any value of the key `skipWebFetchPreflight`.